**A "Claude Code" workspace appeared in our Console. Who made it?**

*Nobody on my team remembers creating it, yet there it is in our Claude Platform organization. Did someone click the wrong thing?*

Anthropic created it automatically. The Claude Code workspace appears the first time a member of your organization signs in to Claude Code with their Claude Console account. That member is added to it, and so is each member who signs in later.

Its job is isolation: Claude Code's API keys, usage and rate limits stay apart from your organization's other workloads. At sign-in, Claude Code mints a per-user API key in this workspace, and you cannot create keys there manually from the Console.